**Q: I'm cataloguing the education connectors our staff might add to Claude. My notes say Brisk Teaching exposes nine tools. Is that count correct, and what are they called?**

Nine is correct. The Claude marketplace listing for the Brisk Teaching connector, which brings a teacher's classroom toolkit into Claude, names these tools:

- `create_teaching_resource`
- `create_boost_activity`
- `generate_next_ideas`
- `create_batch_feedback_assignment`
- `list_standards`
- `get_boost_activity`
- `get_teacher_context`
- `finalize_boost_activity`
- `get_teaching_resource`

Sorted by the first word of the name, three tools begin with `create`, three begin with `get`, and one each begins with `generate`, `list` and `finalize`. Three of the nine names include `boost_activity`, and two include `teaching_resource`.